**Should `glob` and `edit` get the same permission level? They're both just file tools.**

They differ in Claude Managed Agents (beta). `glob`, `read` and `grep` only read files in the sandbox and change nothing, so `always_allow`, which skips approval, is the recommendation. `edit`, `write` and `bash` should get `auto`, where the server evaluates each call. In Python, the agent toolset's `configs` entries look like this:

```python
"configs": [
    {"name": "glob", "enabled": True,
     "permission_policy": {"type": "always_allow"}},
    {"name": "edit", "enabled": True,
     "permission_policy": {"type": "auto"}},
]
```

There are two exceptions. Put `always_ask`, which holds each call for approval, on `bash`, `write` or `edit` if you can't undo that tool's changes outside the sandbox. Also put it on `bash` if you relay end-user text into the session.